**Q: I keep hearing about "skills" for Claude, and honestly I can't picture what goes in one. What sort of knowledge are they meant to hold?**

Think of the things you know about your work but have never written down. Anthropic's December 19, 2025 article on skills and Model Context Protocol (MCP) servers says skills capture the knowledge that would otherwise live in your head, or that gets re-explained every time someone new joins the team. A skill packages that procedural knowledge as instructions, and it can also include scripts, templates and assets. Anthropic contrasts this with MCP, which handles connections to outside tools. Without the context a skill provides, the article says, Claude has to guess at what you want, and with one it can follow your playbook.